In the Claude Rate Limits API, the path `/v1/organizations/workspaces/{workspace_id}/rate_limits` reads the rate limit overrides stored on one workspace. The Anthropic Python SDK wraps it in a `list` method whose positional argument is the workspace ID, and a `for` loop over the result pulls in later pages on its own. The endpoint belongs to the Admin API, so keys scoped to a single workspace don't work. The default client reads the Admin API key from `ANTHROPIC_API_KEY`.

```python
import anthropic

client = anthropic.Anthropic()

rate_limits = client.organization.workspaces.rate_limits.list(
    "wrkspc_01JwQvzr7rXLA5AGx3HKfFUJ"
)

for entry in rate_limits:
    print(entry.group.type)
```